**Q: Who grants access to a client's Ramp data for NumbersGame Ramp, and can we turn it off later?**

The client does the granting. For the NumbersGame Ramp plugin, which lets accounting firms read client Ramp businesses in Claude, each client's Ramp admin approves the access, and that approval happens on Ramp's own consent screen. The access approved is read-only, which matches how the plugin works: it never creates, approves, pays or changes anything in Ramp. As for turning it off, the accounting firm can disconnect it at any time. A firm with many clients gets this approval from each client's admin while using one Numbers Game login for all of them.